**Three Retail AI Deployments Compared: Shopify, L'Oréal and Lotte Homeshopping**

Anthropic's article "How leading retailers are turning AI pilots into enterprise-wide transformation" describes three companies whose AI deployments serve different groups of users.

| Company | What was deployed | Who it serves | What it does |
|---|---|---|---|
| Shopify | Sidekick, an AI assistant powered by Claude | Merchants | Translates complex requests into actionable insights |
| L'Oréal | A multi-agent system with Claude at the core | 44,000 employees across 150 countries | Turns user questions into insights and visualizations |
| Lotte Homeshopping | An AI assistant | Partner suppliers | Provides 24/7 support |

Shopify's case centers on translating between everyday language and queries. A merchant puts a question to Sidekick in natural language, and Claude converts it into ShopifyQL queries, which previously required technical expertise.

L'Oréal's case centers on orchestration, meaning the coordination of many agents. Its system orchestrates 15+ specialized agents that work together on the questions users ask.

Lotte Homeshopping's case centers on round-the-clock supplier support. The assistant handles QA inquiries, validates documentation, and guides partners through regulatory requirements.

The audiences differ, since one deployment faces merchants, one faces the company's own staff and one faces suppliers. Anthropic presents all three as illustrations of a pattern it observed among retail organizations pulling ahead with AI: each started with a specific operational problem, proved value within weeks, and expanded from there.